An agent that turns running-club race results into charts will rely on package managers, and the developer wants its network access limited while those still work. Claude Managed Agents sets this on the environment, which a session later references. In the TypeScript SDK, `client.beta.environments.create` takes a `name` and a `config`:

```typescript
const environment = await client.beta.environments.create({
  name: "race-charts-env",
  config: {
    type: "cloud",
    networking: { type: "limited", allow_package_managers: true, allow_mcp_servers: true },
  },
});
console.log(environment.id); // env_...
```

`type: "cloud"` makes it a cloud environment. The `networking` object selects `limited` networking, with `allow_package_managers` and `allow_mcp_servers` both set to `true`. The returned `environment.id` starts with `env_` and is the value for `environment_id` in `client.beta.sessions.create`. Unless programmatic provisioning is required, the recommended route is to define the environment as a version-controlled file and sync it with `ant apply`.